Consider a custom tool that creates a support ticket, with the client process crashing partway through. After a restart, the same tool call executes a second time, and a careless implementation could produce two tickets. Tools must be safe to repeat for exactly this reason. The rerun is the stated behavior of the reference custom tool loop, Anthropic's restartable TypeScript client loop for Claude Managed Agents sessions (beta), and it applies to any tool that was in progress when the process died.